The Tunnels API accepts two authentication approaches from the stack you run for MCP tunnels on Claude Platform (research preview, for private Model Context Protocol servers):

| | Programmatic access (recommended) | Manual |
| --- | --- | --- |
| Credentials | Short-lived API tokens minted from your identity provider through Workload Identity Federation | Static, supplied by you |
| Tunnel token | Fetched by the stack | Taken from the Console |
| Certificates | CA certificate generated and registered automatically | Server certificate signed by a CA you register in the Console |